A document generator that capped output at 6,000 tokens with thinking off needs roughly 16,000 more on Claude Sonnet 5.6 at `low` effort, which brings it to about 22,000. That total passes 21,333, so the SDK will require streaming. A ticket classifier or a support chatbot making the same move adds only about 1,024. Coding tools and agents share the larger allowance with document work. All of these figures are increases to the Messages API `max_tokens` value for code that formerly ran without thinking.